A freelance game developer on the Pro plan updates Claude Code and notices that the model is Sonnet 4.6, though she had been using Sonnet 4.5 and never switched. The move was part of Claude Code 2.1.69, which changed Sonnet 4.5 users on the Pro, Max and Team Premium plans to be automatically migrated to Sonnet 4.6. Because the migration was automatic, she didn't have to do anything for it to happen. A friend on Max or on Team Premium who used Sonnet 4.5 would have seen the same switch, since those are the three plans that Anthropic's changelog names for this migration.